**Regional availability of models on Amazon Bedrock**

Regional availability on Amazon Bedrock means that a given model is not offered in every AWS region. When you request a model ID in a region that doesn't host that model, Bedrock returns a cryptic error message saying the model doesn't exist. As an illustration, suppose Claude Sonnet is available in us-west-2 and your requests come from us-east-1: those requests fail, even though the model exists in the other region.